**The stopped-proxy check**

The stopped-proxy check confirms that Claude Code self-hosted sessions don't start without the self-hosted Agent Proxy (public beta). Stop the proxy, start a session at claude.ai/code in your self-hosted environment, and start the proxy again afterward. It passes when the session doesn't start and the runner's log or the session's error contains `the self-hosted agent proxy at`. Run it last, and only while no other runner uses the proxy, because an outage can interrupt running sessions. Skip it on runners that set `SELF_HOSTED_RUNNER_SKIP_AGENT_PROXY_CHECK=1`.